Hana builds a crossword clue generator in Python. She has two small functions that wrap calls to Claude, and she cannot remember when they go inside square brackets and when they do not.

Those functions are middleware in the Anthropic Python SDK, meaning code that runs before a request goes out and after the response returns. The form depends on where she attaches them:

```python
# For all requests: a list at client creation
client = Anthropic(middleware=[first, second])

# For one request: each as its own argument
client.with_middleware(first, second)
```

The `middleware` parameter of `Anthropic` takes a list. The `with_middleware()` method takes one argument per function, with no brackets. It also returns a copy of the client, on which Hana makes the call. She must not close that copy, since it shares its HTTP client with the original.